**`Timeout.builder().read(...)` for streams in the Anthropic Java SDK**

The `read` setting on `Timeout.builder()` controls how long a started stream may go without data in the Anthropic Java SDK. By default such a stream fails after 5 minutes of silence. To change the limit, pass a `Timeout` as the `timeout` of the streaming Claude API request:

```java
Timeout.builder().read(Duration.ofMinutes(15)).build()
```

This value allows 15 minutes with no data. Supplying `Duration.ZERO` means no limit.